Kenji, who builds internal apps for a bike repair chain, has been asking Claude in the prompt to reply in a special text format, then parsing it to decide when to save something. He wants a proper way to tell Claude which function exists.

Tool use on the Claude API does this. In the Claude Cookbook's Pydantic tool use recipe (April 12, 2024), a client-side tool, which the application runs itself, is a Python dictionary with `name`, `description` and `input_schema`, placed in a `tools` list. This shortened version keeps only the `note` field:

```python
tools = [{
    "name": "save_note",
    "description": "A tool that saves a note with the author and metadata.",
    "input_schema": {
        "type": "object",
        "properties": {"note": {"type": "string", "description": "The content of the note to be saved."}},
        "required": ["note"],
    },
}]

message = client.messages.create(
    model=MODEL_NAME, max_tokens=4096, tools=tools, messages=messages
)
```

Here `client` is `Anthropic()` from the Python SDK, `MODEL_NAME` is `"claude-opus-5-5"`, and `messages` holds the user's request.